# Which filter to use on `GET /v1/sessions`

List Sessions, the Claude API endpoint that returns sessions in the Managed Agents beta (`anthropic-beta: managed-agents-2026-04-01`), has several optional query filters. The right one depends on what you already know about the sessions you want.

| You know | Use | It matches |
|---|---|---|
| The agent | `agent_id` | Sessions created with that agent ID |
| The agent and one version of it | `agent_id` plus `agent_version` | Sessions of that agent version |
| The deployment | `deployment_id` | Sessions created by that deployment ID |
| A memory store | `memory_store_id` | Sessions whose resources contain a `memory_store` with that ID |
| The current state | `statuses[]` | Sessions with a listed status |
| A time window | `created_at[...]` | Sessions created in that window |

**Agent or deployment?** `agent_id` asks which agent a session was created with, while `deployment_id` asks which deployment created it. `agent_version` is an int32 number and cannot stand alone: it applies only when `agent_id` is also set.

**One status or several?** The possible values are `rescheduling`, `running`, `idle` and `terminated`. Repeating the parameter, as in `statuses[]=running&statuses[]=idle`, matches sessions in any of the given statuses.

**Inclusive or exclusive bounds?** All four time parameters take date-time strings. For the start of a window, `created_at[gte]` includes the exact moment and `created_at[gt]` excludes it. For the end, `created_at[lte]` includes the moment and `created_at[lt]` excludes it. A session created at exactly `2026-03-15T10:00:00Z` matches `created_at[gte]` and `created_at[lte]` set to that time, and it matches neither `created_at[gt]` nor `created_at[lt]`.